# Prompt review: asking Claude to draft a personal benchmark

A scientist wants a personal benchmark, a small test of whether AI is improving at their own tasks, and submits this prompt for review:

```text
Suggest some tests for my work. I'll send files later.
```

**Comment 1: the item structure is missing.** A benchmark item has two parts, an input and what good looks like. The input is the real material for Claude to work on, such as a paragraph from a draft, spelled out completely. The prompt should request both parts for every item.

**Comment 2: it depends on files.** The first draft should contain short made-up inputs as text. Tell Claude not to rely on any file from you and not to settle for describing an input.

**Comment 3: size and difficulty are unstated.** Keep the benchmark small, and include tasks beyond what Claude can do yet, since today's failures are where progress will show.

**Comment 4: context.** The benchmark should come from your own work, so send the prompt in a chat where Claude already knows that work.

The version used in the Claude Academy course "AI Fluency for Scientists (beta)" addresses these points:

```text
Based on what you know about my work, draft a five-item benchmark that would show whether AI is getting better at the things I care about. Make at least two items hard enough that you would probably fail them today.

For each item, write out a short made-up input in full, as text, and say what a passing answer looks like. Don't just describe the input, and don't rely on any file from me.
```

It fixes the count at five items and requires that at least two be hard.